The path `/v1/organizations/workspaces/{workspace_id}/rate_limits/{rate_limit_id}` accepts a `POST` request that changes a workspace's rate limits in Claude's Rate Limits API. One request addresses one workspace and one rate limit group (a model group, for example), and it can either set overrides on that group or clear them. Like the rest of the Rate Limits API, it belongs to the Admin API and needs Admin API credentials; keys scoped to a single workspace don't work. Claude Platform on AWS doesn't offer setting workspace rate limits.